The Claude GitHub App is where access to private repositories is arranged for Claude's GitHub integration. A GitHub administrator can grant access there directly, choosing between letting Claude access all repos or only specific ones. A user without those permissions can instead send a request to the administrators of the GitHub organization. The usual sign that this step is needed is that Claude cannot access a repository even though a valid URL was entered.